**Who can read a saved login on a shared computer?**

A library office has one desktop PC used by four staff members, each with a separate operating system login. Mei, who manages it, wonders whether a colleague could pick up her saved Claude login for Word from the disk.

The Claude for M365 add-in stores its sign-in credentials without encrypting them. What protects the copy in browser storage is the operating system account. Another standard account on that machine is unable to read Mei's copy, but an administrator account can read it. Disk encryption, if the device uses it, protects the device at rest.

So Mei should check which of the four logins are administrator accounts, since those can reach the credentials, and whether disk encryption is in use on the PC. Colleagues with standard accounts are kept out by the account boundary.